**I assumed Claude Opus 4.8 thinks by default, but my Claude API requests don't seem to trigger any thinking. Did I miss something?**

You missed one setting. On Claude Opus 4.8, thinking is off until you explicitly turn it on. To enable it, set the `thinking` parameter to the adaptive type in your request:

```text
thinking: {type: "adaptive"}
```

A request to Claude Opus 4.8 that leaves this out runs without thinking. The mode it enables is called adaptive thinking, and once it's on, you can steer how often the model triggers it by adding guidance to your prompt.